At a mobile game studio, an administrator tracks in a spreadsheet which codebases Claude may use from Slack, then copies every change over by hand. The build engineer would prefer a file in version control that a pipeline applies.

That is a job for the Bundle repositories part of the Claude Tag API, a beta for Claude Enterprise organizations only. A Claude Tag Bundle gives Claude access to GitHub repositories wherever it is attached in Slack. Managing its repositories through the API suits three needs:

* Keeping a version-controlled list of the repositories that Claude can use from Slack
* Granting or removing a team's repositories from a pipeline
* Letting Claude read a repository without writing to it

The studio's plan matches the first two. If the administrator needs just one change on a single occasion, editing the Bundle in claude.ai is the route to take instead.